`speed: "fast"`, the fast mode setting, has to be removed in two situations when migrating to Claude Fable 5.2 or Claude Mythos 5.2. The first is Claude Managed Agents, where the setting sits in the agent's `model` object. The second is any platform or hosting option on which fast mode isn't listed as available for the model being adopted.